**Claude Mythos and the ambiguous 404**

Claude Mythos 5.2, Claude Mythos 5.1 and Claude Mythos 5 require 30-day data retention unless the organization qualifies to use them with zero data retention. On the Claude API, an unmet requirement for these models produces a 404 `not_found_error`. That response has a second possible meaning: the organization may not have access to the model. Because of this, the first step is asking the account team to confirm access. Turning on data retention comes after that confirmation.